Some Claude API traffic cannot be matched by a prompt cache pre-warm at all. A team running Claude 4.6, an earlier model or Claude Mythos Preview with extended thinking might try to reproduce its live thinking configuration in a startup call that produces no output. The API answers that call with an `invalid_request_error`. The conflict is between `max_tokens: 0`, which makes the call a pre-warm, and `thinking.type: "enabled"`, which is the extended thinking setting. Adaptive-thinking traffic does not have this problem, and its `thinking` and `effort` values can be sent in the pre-warm.